Scaffolds for below-level science students rest on a conceptual prerequisite, while the extension for above-level students rests on a Forward Performance Expectation (PE). A teacher plan from Anthropic's `k12-lesson-differentiation` skill records both as a standard code with a gist no longer than 10 words. Beside them are the Science and Engineering Practices and Crosscutting Concepts, named with the same 10-word limit, and a brief Disciplinary Core Idea. Full standard text is never re-pasted here, since the density rule allows the verbatim PE only once, in the header. The skill calls this list the Three-Dimensional Map.